**My understanding is that if I haven't said who's approving, the Claude for Manufacturing plugin asks one time and then drops it if I won't say. Have I got that right?**

Yes. When the approver's name has not come up in the conversation, the plugin's shared reply rules tell Claude to ask once, and to do it in the same turn as the request for the yes. The wording is *"Who should I record as approving this?"* Should you decline to give a name, Claude records `not given` and tells you that it has done so. It never fills the name in on its own, whether from the session account, git config or any similar place.